**What beta turns on server-side compaction for a runner agent?**

*Tool runner, long sessions. Need the exact identifiers. Also, is streaming off the table?*

Streaming is supported by the Claude SDK tool runner (beta), and so is compaction. For server-side compaction you need two identifiers, which look alike but go in different places:

- the beta: `compact-2026-01-12`
- the edit: `compact_20260112`, placed in `context_management`

The beta name uses hyphens, and the edit name uses an underscore with an unbroken date. Keep this beta separate from `compact-2026-09-04`. That one belongs to the on-demand helpers, `compact_before_next_turn()` and `compactBeforeNextTurn()`, which compact at a moment that you choose.